An open-source maintainer is about to add a project instruction file for Claude Code and wants to know how long it should be and how to stop it from decaying.

Anthropic's June 18, 2026 recommendations for CLAUDE.md, the markdown file that loads at session start, are to keep it under 200 lines, give it an owner, and review changes to it like code. Length matters because every line costs tokens in each session. Anthropic suggests thinking of the file as an overview of the codebase, or as an index pointing to other files where Claude can find more information as needed.

The content should follow the same rules as any prompt: be explicit, explain the why behind constraints, and show examples. The maintainer would therefore state each convention plainly, add its reason, and include a sample.